An Owner of a Claude Team or Enterprise organization who wants to know where the organization's plugins come from, whether each of those sources has synced, and how many items each one holds can see all three in a single list. From that list, picking one marketplace leads to a page for choosing its sync timing and the starting availability of its plugins, meaning who can see or install them. The list is the **Marketplaces** tab or page in **Organization settings**.